**Deciding which admin keys to hand out sparingly**

When distributing Enterprise Admin API keys for the Claude Tag API (a beta for Claude Enterprise organizations only), look for the keys that can put code into Claude's sessions in Slack. Code gets there through plugins added to a Claude Tag Bundle, the set of tools Claude has in the channels and workspaces where the Bundle is attached. One scope permits that addition with no other scope alongside it: `write:claude_tag`. Keep the group of people holding such a key small.